The macOS Video SDK skill, a file in the partner-built Zoom plugin for Claude in anthropics/knowledge-work-plugins, includes among its important notes the advice: "Keep app-level session state management explicit." The note applies to macOS apps built on the Zoom Video SDK. In the skill's implementation path, such an app joins a session, maps participant and media events to desktop windows and views, and later handles leave, shutdown and resource cleanup.